A pre-warmed entry in the Claude prompt cache, written by a `max_tokens: 0` Messages API request, can be wasted in two ways. The first is putting the `cache_control` breakpoint on the placeholder user message: the entry is then keyed to the placeholder, so the follow-up request won't hit it. The second is warming with a thinking configuration or `output_config.effort` that differs from what follow-up requests send. Those values are rendered into the prompt, so real traffic may never hit the entry.